**Q: Weird output in the Claude Cookbook orchestrator-workers sample: descriptions print like `>Write a detailed, feature-focused description ... etc.)<`. Is the model adding those angle brackets?**

The brackets come from the Python parser, not from the model. `parse_tasks()`, which converts the orchestrator's XML subtask list into dictionaries, removes the description tags by slicing:

```python
elif line.startswith("<description>"):
    current_task["description"] = line[12:-13].strip()
```

`<description>` is 13 characters long and `</description>` is 14, so `line[12:-13]` cuts one character too few at each end. The `>` of the opening tag and the `<` of the closing tag stay attached, giving every parsed description a stray leading `>` and trailing `<`. Changing the slice to `line[13:-14]` removes both tags fully. The type slice, `line[6:-7]`, already matches its tag lengths.